A genealogy program shows two panes side by side: a long list of relatives and a wide family tree. The developer's agent needs to move through one pane while leaving the other still, and the tree requires sideways movement.

The `scroll` member of the computer use toolset (`computer_toolset_20260801`), called by Claude Opus 5.5 on the Claude API, handles both. `scroll_direction` is `"up"`, `"down"`, `"left"`, or `"right"`, and `scroll_amount` counts scroll-wheel clicks. An optional `coordinate` says where to scroll; when it is omitted, the application scrolls at the current cursor position. Optional modifier keys go in `text`. Three clicks down over a pane at `[500, 400]` arrive as:

```json
{
  "type": "tool_use",
  "id": "toolu_...",
  "name": "scroll",
  "toolset_name": "computer",
  "input": {
    "coordinate": [500, 400],
    "scroll_direction": "down",
    "scroll_amount": 3
  }
}
```